# Questions about credentials in a cma-dispatcher deployment

`cma-dispatcher` polls a Claude Managed Agents (CMA) environment's work queue and assigns sessions to Kubernetes sandbox pods. These answers cover where its credentials travel.

**Is the environment key ever placed in a sandbox?**
No. The dispatcher is its sole holder. A sandbox pod's `worker` container also has nothing that the dispatcher accepts.

**Does a password in `ANTHROPIC_BASE_URL` stay with the dispatcher too?**
It does not. Sandboxes are handed the URL whole. The dispatcher strips a user name and password written ahead of the host from its own requests, which keeps them out of any error that quotes a request's URL.

**What does this startup line mean?**

```
level=WARN msg="GODEBUG http2debug is on: the HTTP/2 debug lines on standard error can include credentials from headers and bodies; remove http2debug from GODEBUG wherever real credentials are in use"
```

`serve` and `preflight` each log it while `GODEBUG` contains `http2debug=1` or `http2debug=2`. Under either value, Go prints the headers of outgoing HTTP/2 requests and up to 256 bytes of every incoming body chunk to standard error. The environment key, the Kubernetes token and work item secrets from the CMA API can reach the log that way.

**Is `http2debug=2` worse?**
Yes. It also prints incoming headers and up to 256 bytes of each outgoing body chunk, which can expose pod tokens, assignment nonces and the beginning of each work item handed out.

**Whose Kubernetes token is at risk during `preflight`?**
Yours, if your kubeconfig uses one, because `preflight` runs the install checks with your own kubeconfig.

**Can anything run without credentials?**
`cma-dispatcher -version` can. It exits before loading configuration and needs neither an environment key nor a cluster.